**Reassigning seats with the Tier dropdown**

The Tier dropdown moves a member between Standard and Premium seats within the existing allocation of a legacy seat-based Claude Enterprise plan. Admins and above can reassign seat types with these steps:

1. Go to Organization settings > Members.
2. Find the member to reassign.
3. Click the dropdown under Tier.
4. Select "Standard" or "Premium."

Members moved from Premium to Standard get lower usage limits, and members moved from Standard to Premium get higher ones.